Priya built a small seating-chart widget that should appear in a Claude conversation when her server's tool runs. She asks Claude to show the chart, sees that the tool was called, and gets no chart. She has been guessing at causes and redeploying.

Her widget is an MCP App, an interface that Claude displays for an MCP (Model Context Protocol) tool call. The symptom is typical: when an MCP App fails to render or load correctly, the tool call usually still shows up in the conversation, so a visible call does not prove that the app loaded.

Priya can look at the running app directly. Claude Desktop and the Claude iOS app both let developers inspect a running MCP App with browser developer tools. On desktop she uses Claude Desktop's Developer Tools, and for the iOS app she uses Safari's Web Inspector from a connected Mac.